The architecture diagram in the "Transcription Bot (Linux)" guide of the partner-built Zoom plugin for Claude has four stages. A meeting starts, a Meeting SDK bot runs on Linux/Docker, a raw audio stream in PCM format at 32kHz, 16-bit comes out, and a transcription service (AssemblyAI) receives it. Three numbered steps accompany the flow: get an OBF token, the token for joining external meetings, through the REST API; call StartRawRecording; and store the transcript.